**I closed the terminal I used for Claude Admin API work. That clears everything, doesn't it?**

Only the environment variables. The `unset ANTHROPIC_API_KEY` and `export ANTHROPIC_AUTH_TOKEN` commands affected just that shell, so closing it undid them. Had you kept it open, you would unset `ANTHROPIC_AUTH_TOKEN` and set `ANTHROPIC_API_KEY` again if you use it.

The `ant` CLI profile is a separate matter. You still need to switch the active profile back, and even then the profile you signed in under keeps its credential on disk. If you won't need it for your next admin session, log out by profile name:

```bash
ant auth logout --profile admin
```

That revokes the profile's tokens on the server and deletes the credential.